Claude Tag accepts adjustments to its escalation triage from anyone in the channel. Any member of a support team's escalations channel can correct a severity that Claude assigned, correct the owner it chose, or change when Claude alerts a person. These changes are not reserved for the person who sent the original triage instruction.